**Q: Our clinic does both immigration and housing work, and each side has its own intake sheet. I assume the legal-clinic setup makes me pick one master form?**

No, you don't have to choose. The `cold-start-interview` skill, which handles the professor's one-time setup of the legal-clinic plugin in anthropics/claude-for-legal, tells Claude to take all of the forms when a clinic has separate intake forms per practice area, and immigration vs. housing is the example it gives. Intake forms supply the practice-area-specific fields and become the backbone of `/client-intake`, the plugin's student intake command. The interview also asks for a scrubbed example case file if you have one. That file has a different job: it shows what a well-documented case looks like in your clinic.